A telemetry destination in the Claude API is an OpenTelemetry export target (an OTLP/HTTP endpoint) that is owned by an organization. Each destination covers some set of workspaces. Routing follows that coverage: the spans of a workspace are delivered to every destination that is enabled and that covers the workspace, so a workspace covered by two enabled destinations sends its spans to both.